**Capping how long a warehouse assistant sits idle**

An inventory assistant triggers stock reconciliations that sometimes stall. Its developer wants no single pause to run longer than ten minutes.

On the Claude API, slow custom tool calls can run as async tools, and Claude pauses for their results by calling the wait tool. The optional `max_wait_seconds` field on that tool's entry states the longest that one wait can last. It takes an integer number of seconds, with `1` as the lowest value and `86400` (24 hours) as the highest. Ten minutes is `600`:

```json
{ "type": "wait_20261101", "name": "wait", "max_wait_seconds": 600 }
```

The API passes this value to Claude but doesn't enforce it. The developer's own tool loop has to apply the ten-minute limit to each `wait` call.